**If I let `claude plugin eval` use Bash, can those commands touch my home folder or the internet?**

Granting `Bash` in any form, even a narrow rule like `Bash(npm test *)`, puts every command under Claude Code's OS-level sandbox. Writes can only land in the run's workspace. Your home directory and your Claude Code configuration can't be read. Network access reaches only the domains you grant through a `WebFetch` rule:

```bash
claude plugin eval . --allow-tools "Bash(npm test *)" "WebFetch(domain:example.com)"
```

Scaffold scripts enabled with `--scaffold` and real MCP servers are different: those run as you, outside the sandbox.